An Enterprise Admin API key is mandatory for every Plugins API endpoint in a Claude Enterprise organization. The key has to hold the `read:plugins` scope, the `write:plugins` scope, or the two together. Scopes line up with HTTP methods: `GET` endpoints accept `read:plugins`, while `POST` and `DELETE` endpoints accept `write:plugins`. This mapping is not exclusive, as some endpoints accept other scopes too, and two further scopes also allow reads.